A "discriminatory" patent license, under section 11 of the GNU General Public License v3.0, leaves out, prohibits the exercise of, or is conditioned on not exercising rights that the License specifically grants. Conveying a covered work is barred for anyone in an arrangement where they pay a third-party software distributor according to how much they convey, and the distributor grants recipients such a license for the conveyed copies or primarily for specific products or compilations containing the work. The exception covers arrangements entered into, or patent licenses granted, prior to 28 March 2007. THIRD_PARTY_NOTICES.md in anthropics/skills reproduces this for FFmpeg 7.0.2.